**Model IDs for Claude 4.6 and later on Google Cloud (Google managed)**

Claude Models on Google Cloud (Google managed) identifies Claude 4.6 and later models with Agent Platform API model IDs that carry no date suffix. The Opus IDs are `claude-opus-5-6`, `claude-opus-5-5`, `claude-opus-5`, `claude-opus-4-8`, `claude-opus-4-7` and `claude-opus-4-6`. Sonnet is available as `claude-sonnet-5-6`, `claude-sonnet-5-5`, `claude-sonnet-5` and `claude-sonnet-4-6`. For Claude Haiku 5.5, the ID is `claude-haiku-5-5`. Each ID is the lowercase model name with hyphens in place of spaces and dots.